An editor's auto-import keeps coming up empty for a developer extending a public library's catalogue tool. He is writing the Java class that passes a librarian's request to an agent, and he has been trying the package that holds the session classes.

Claude Managed Agents receives user messages as session events, and the Java SDK keeps both required classes one level deeper, in `com.anthropic.models.beta.sessions.events`. `EventSendParams` is the request, and `BetaManagedAgentsUserMessageEventParams` is the user message event inside it.

```java
import com.anthropic.models.beta.sessions.events.BetaManagedAgentsUserMessageEventParams;
import com.anthropic.models.beta.sessions.events.EventSendParams;

client.beta().sessions().events().send(session.id(), EventSendParams.builder()
    .addEvent(BetaManagedAgentsUserMessageEventParams.builder()
        .addTextContent("Find duplicate records in the import file")
        .build())
    .build());
```

Both classes come with the `com.anthropic:anthropic-java` dependency, and the `beta` in the package path matches the `client.beta()` namespace. In the snippet, `client` is the Anthropic client and `session` is a session created earlier. Its event stream should be opened before the send, since it carries only later events.